A business school student preparing for interviews knows that a fund put $100 million into a company and took out $250 million five years later. How many times did the money multiply, and what yearly rate does that imply?

The returns-analysis skill in Anthropic's anthropics/financial-services repository defines both measures. MOIC (multiple on invested capital) is exit equity value divided by equity invested. IRR (internal rate of return) is the rate r that solves the second equation below, adjusted for any interim cash flows:

```
MOIC = Exit Equity Value / Equity Invested
Equity Invested × (1 + r)^n = Exit Equity Value
```

For the student's case, MOIC is 250 / 100, or 2.5x. With n equal to 5 and no cash flows in between, 100 × (1 + r)^5 = 250 gives an IRR of about 20.1%. Any interim cash flows would require adjusting that IRR.